**`tools.memory_toolset_20261030.configs.type`**

`type` is an optional string on a `tools.memory_toolset_20261030.configs` entry in `anthropic_beta_bedrock_agent`, the Anthropic Terraform provider's resource for a Managed Agents agent on Amazon Bedrock. If it is set, it must equal the entry's `name`, the required attribute that identifies the memory tool. It takes the same seven values as `name`: "memory_list", "memory_read", "memory_search", "memory_write", "memory_str_replace", "memory_append" and "memory_delete".

```terraform
configs = [{ name = "memory_read", type = "memory_read" }]
```